**How Claude Reads a Tool Definition**

A user-defined tool in the Claude API is declared with three parts: a `name`, a `description`, and an `input_schema`, which is a JSON Schema for the tool's inputs. These parts are written for Claude to read, and their wording affects which tool gets called.

The description carries much of that weight. Claude relies heavily on it to work out when a tool applies and how to use it, so a detailed description is worth the extra words. A good one says what the tool does and also states the situations that call for it.

Names should be specific as well. Between `weather` and `get_current_weather`, the second is the better choice, because it names an action and says which weather is meant.

```json
{
  "name": "get_current_weather",
  "description": "Get current weather for a location. Call this when the user asks about conditions right now in a named city.",
  "input_schema": {
    "type": "object",
    "properties": {
      "location": {
        "type": "string",
        "description": "City and state, e.g., San Francisco, CA"
      }
    },
    "required": ["location"]
  }
}
```

A definition also sits among the other tools in the same request, and the size of that group matters. Too many tools can confuse the model, so the set should stay limited and focused. An assistant that answers weather questions, for example, has little reason to carry tools for sending email or searching an unrelated database. Leaving those out gives Claude fewer options to tell apart.